**How fast should the earnings update be out, and does it matter which consensus numbers get used?**

The timeliness checks of the earnings-analysis skill in Anthropic's anthropics/financial-services repository set a window of 24-48 hours: the report should be published within that time after the earnings release. The choice of consensus matters as well. Consensus estimates must be the pre-earnings figures, not post-earnings ones. A third check requires all data in the report to come from the latest quarter, which matches the workflow's opening warning that using outdated earnings data is the #1 mistake in earnings analysis.